**Marketplace sync and Bedrock sign-in calls**

Plugin marketplace sync in Claude Desktop on 3P, for the marketplaces you configure, uses the app proxy. The `aws` CLI calls that the app makes for Amazon Bedrock sign-in use it too. In both cases the proxy is resolved for the specific host being contacted. The app proxy is the proxy from `egressProxyUrl` or `egressProxyPacUrl` if one of them is set, and otherwise the proxy from the OS settings.